**Security note: evaluating a skill before Claude runs it**

A skill extends Claude with instructions and bundled files, and it may include third-party packages and software, or tell Claude to install them, for use while completing a task. Two risks matter most. Prompt injection manipulates Claude into executing actions you did not intend. Data exfiltration is caused by malicious package code or by prompt-injected data leaks.

**Manual review.** Install skills only from trusted sources. For anything less trusted, and that can include a skill shared by a colleague, review it before enabling. Begin with the contents of the bundled files to learn what the skill does. Give extra scrutiny to code dependencies, to resources like images and scripts, and to any instruction or code telling Claude to connect to external network sources that may be untrusted.

**Automated checks on Enterprise plans.** Where an Enterprise organization has skill scanning turned on, every third-party skill you upload or edit is checked for malicious content before it is allowed to run. Most scans take about one to two minutes. A blocked skill stays unusable until you fix what was flagged and upload it again.

Also on Enterprise, a skill shared with you directly by a colleague can show up already enabled if it passes Anthropic's automated checks. The accompanying notice lets you click "View" or "Turn off." A later change to that skill may disable it until you review and re-enable it.

**Removal.** To get rid of a custom skill you uploaded, click it in your skills list, disable it with the toggle in the upper right corner, click "..." beside the toggle, select "Delete," and confirm with "Delete." Re-uploading the file brings it back.